The depmap script of the Claude Code Migration Kit builds a dependency map of the code being migrated. During its Step 1 trial in Run 1 (toml 0.10.2, Python to TypeScript), `--root` was pointed at the package directory instead of the repo root, and the script silently produced 0 edges. The run notes describe the result as "a wrong map that looks like a clean map". The kit was fixed in response: the script now warns when it finds 0 edges across multiple files.